**Archiving a vault credential to re-authorize Sentry**

`ant beta:vaults:credentials archive` is the key step for re-authorizing Sentry in Anthropic's Sentry triage quickstart. The user looks up the vault ID in `claude-lock.json` under `./vaults/sentry-triage.yaml`, runs these commands and approves in the browser:

```bash
ant beta:vaults:credentials list --vault-id <vault-id>
ant beta:vaults:credentials archive --vault-id <vault-id> --credential-id <credential-id>
./agents/setup.sh
```

The sequence works because `setup.sh` skips OAuth whenever a listed credential matches the MCP URL, and archived credentials are not listed.